Staying in control of Claude's work in Claude Enterprise rests on a permission default and a review step. Inside its cloud workspace, Claude handles code and files independently, while most actions beyond the workspace (not every one) prompt it to ask first. Whether users may alter that default is up to their organization. Reviewing the output before sharing or using it is the user's part. This is how unified Claude, which combines chat and Cowork, behaves by default.